**The tools-over-prompts principle in "Building with the Claude API"**

Claude Academy's "Building with the Claude API" course states a key principle of working with AI: when the model has limitations, extend its capabilities through tools rather than trying to work around those limitations in prompts. Tools here are capabilities the developer builds for Claude to call. They bridge the gap between what Claude can do naturally and what an application needs. The course's reminder project demonstrates the principle with three custom tools.